**Apart from the time limits, what makes tap-mode voice dictation stop in Claude Code 2.1.332?**

Sending the prompt stops it. Claude Code 2.1.332 also changed tap-mode voice dictation to stop and say why in four other situations: you edit the prompt, a panel covers the prompt, the connection is lost, or a separate recorder program is lost. If dictation ends because you typed a correction into the prompt, for example, that is intended behavior in this version, and Claude Code tells you the reason it stopped.